**Linked billing: can two of my user profiles bill the same customer organization?**

**Answer:** Not within one app. Linked billing (beta on the Claude API) is one-to-one in both directions for a given OAuth app. A customer's Claude organization can link to just one of your user profiles, the records in your organization that stand for customers. Likewise, a single profile can link to just one Claude organization, so you also can't spread one profile across several organizations. Work out which profile represents which organization before you link your first customer.